All the access that the key needs comes from the policy you wrote, so the last screens of the AWS KMS Create key wizard are mostly about getting that policy in place for Claude Platform on AWS. Skip key users and leave **Other AWS accounts** blank on the Define key usage permissions screen. On Edit key policy, click **Edit** and overwrite everything there with your policy rather than adding to it. Clicking **Finish** on Review then creates the key for CMEK (customer-managed encryption keys).